# Timeline: One Uncleared Check, From Day 0 to Day 90+

This timeline follows a hypothetical outstanding check, meaning one that was issued and recorded in the general ledger but has not cleared at the bank. The stages come from the reconciliation skill in the finance plugin of Anthropic's knowledge-work-plugins repository, which sorts reconciling items into four age buckets in order to identify stale ones that need escalation.

**Days 0-30: Current.** The check is within the normal processing cycle, and the only action is to monitor it.

**Days 31-60: Aging.** Monitoring gives way to investigation. Someone follows up to learn why the check has not cleared.

**Days 61-90: Overdue.** The check has now crossed the first age trigger in the skill's example escalation table, where an item older than 60 days gets supervisor follow-up.

**90+ days: Stale.** Under the second example trigger, an item older than 90 days gets controller or management review.

**Across periods.** The same table has a trigger for the pattern as a whole: a growing trend over 3 or more consecutive periods leads to a process improvement investigation. All of these triggers are illustrative, and the skill tells each organization to set thresholds by its own materiality level and risk appetite.

Two of the skill's best practices apply throughout. Follow-through means tracking the open check until it is resolved instead of carrying it forward indefinitely. Root cause analysis applies if an item of this kind keeps recurring, in which case the underlying process issue is investigated and fixed.